**Identifying the group and the user to remove**

Removing a User from an RBAC Group in the Claude API requires two IDs, each placed in the URL path as a string. The group's ID follows `rbac_groups/` and the User's ID follows `members/`:

```
DELETE /v1/organizations/rbac_groups/{rbac_group_id}/members/{user_id}
```

In the beta Remove RBAC Group Member endpoint, these path parameters are named `rbac_group_id` and `user_id`. Only Claude Enterprise organizations can call it, and it cannot change membership of identity-provider-provisioned groups, whose source type is `"scim"`.